A hospital group's IT director has ten minutes before a planning meeting and wants to know what changed for security teams running Claude Enterprise. Anthropic's announcement of November 5, 2026 covers four areas. The security center shows how an organization's Claude settings compare with Anthropic's recommended configuration. Inference hooks, now generally available, send prompts and tool calls to the organization's data security tools for a check. Centralized management gives a company one admin console for company-wide settings. The additional access controls let teams sign members out through the Admin API, manage their IP allowlist themselves, and block personal and other outside Claude accounts in Claude Desktop on managed computers. These features are available for Claude Enterprise, with some exceptions during beta, so the director should check the Help Center, where Anthropic lists those exceptions, before promising any one of them to the meeting.